Claude Cowork's built-in browser, the side-panel browser Claude uses to open sites, read pages and fill forms, is available in the Cowork desktop app. Anthropic lists it for four plans: Pro, Max, Ultra and Team. On Enterprise, administrators manage the feature, and they do so under Organization settings → Cowork.